An inventory extractor built on Claude might want a pack size that is a whole number, at least 6, at most 48 and divisible by 6. Structured outputs in the Claude API can express only the first part, since integer is a supported type alongside number, string, boolean, null, array and object. The remaining rules need keywords that are unsupported:

```json
{"type": "integer", "minimum": 6, "maximum": 48, "multipleOf": 6}
```

Complex array constraints are unsupported too. The Python and TypeScript SDKs check such rules client-side when they come from a Pydantic model or Zod schema, but not from a raw schema.